**Can I hard-code a switch over the values in `error.details.unsupported`?**

Yes, with a default branch. On a `thread_unsupported_request` 400 from message threads (Claude API beta, header `message-threads-2026-08-12`), the field isn't always present. When it is, it holds one of these:

- `context_management`: context management or compaction that threads don't support.
- `cache_control`: more than 4 `cache_control` breakpoints.
- `fallbacks`: the request sets `fallbacks`, and your organization can't use them with threads.
- `hipaa`: your organization has HIPAA readiness enabled.
- `inference_hooks`: your organization has Inference hooks turned on.

```json
"details": {
  "error_code": "thread_unsupported_request",
  "unsupported": ["cache_control"]
}
```

The API can add new values. For anything your code doesn't recognize, resend the full conversation without `thread`.